**The customer service agent in the compaction recipe**

The Claude Cookbook recipe "Automatic context compaction" (November 24, 2025) demonstrates history compression in the Anthropic Python SDK with a customer service agent that processes a queue of support tickets. The agent has seven tools:

- `get_next_ticket` retrieves the next unprocessed ticket.
- `classify_ticket` categorizes the issue as billing, technical, account, product or shipping.
- `search_knowledge_base` finds relevant help articles and solutions.
- `set_priority` assigns low, medium, high or urgent.
- `route_to_team` sends the ticket to the appropriate support team.
- `draft_response` creates the customer-facing response.
- `mark_complete` finalizes the ticket.